OffDeal, an AI-native investment bank, found that its deepest constraint before the Claude Agent SDK was context, meaning the information a model has available when it works on a task. A single deal can involve more than a hundred million tokens of relevant material, including buyer profiles, past transactions, financial documents and market data. In Anthropic's case study, CEO and founder Ori Eldarov put it this way: "The gap was coming not from the model intelligence, but from context, lack of context."